**Two input token numbers that disagree**

Finance analyst Beatrix is tallying Claude Code usage from trace data. One input column shows a small number and another shows a much larger one for the same request, and she nearly reported it as a bug.

Both are correct, because they count differently. On the `claude_code.llm_request` span in Claude Code tracing (beta), `input_tokens` excludes tokens read from or written to the prompt cache. Those appear in `cache_read_tokens` and `cache_creation_tokens`. In contrast, `gen_ai.usage.input_tokens` includes cache reads and writes, so adding cache counts to it would count them twice.

Version matters too. The attributes `gen_ai.usage.input_tokens`, `gen_ai.usage.output_tokens`, `gen_ai.usage.cache_read.input_tokens`, and `gen_ai.usage.cache_write.input_tokens` require Claude Code v2.1.331 or later. Beatrix picks one family of attributes for her spreadsheet and labels whether the input figure includes cache tokens.